**Optional configuration of the Automox MCP server**

The Automox MCP (Model Context Protocol) server, packaged as a Claude Desktop Extension, supports two features that depend on configuration: read-only mode and modular tool loading. Both are optional. The plugin's Claude marketplace listing states: "Read-only mode and modular tool loading are supported via optional configuration." The server as a whole exposes 133 MCP tools across 18 domains.